A training coordinator at a biotech firm must decide which Claude workshops to run next quarter. A single total of active users does not tell him whether people are coding, chatting or designing.

The Get Activity Summaries endpoint (`GET /v1/organizations/analytics/summaries`) in the Claude API's beta organization analytics breaks activity out further. Each daily entry includes daily, weekly and monthly active user counts under eight prefixes: `chat_`, `cowork_`, `chat_cowork_unified_`, `claude_code_`, `claude_design_`, `claude_tag_`, `office_agent_` and `science_`. The names follow one pattern, as in `claude_code_weekly_active_user_count`, `chat_daily_active_user_count` and `claude_design_monthly_active_user_count`. Entries also include `science_entitled_user_count`.

He asks a developer to request a date range and chart the weekly counts side by side. The firm must be on a Claude Enterprise plan, and the developer's API key needs the `read:analytics` scope.